**`--http-put-response-hop-limit 2` for Claude apps gateway on EC2 credentials**

The `--http-put-response-hop-limit 2` option of `aws ec2 modify-instance-metadata-options` raises an instance's IMDSv2 hop limit above its default of 1, the value that stops instance-metadata credentials inside a container. With it, a Claude apps gateway container on AWS can load credentials from the instance for Amazon Bedrock requests.

```bash
aws ec2 modify-instance-metadata-options --instance-id <id> --http-put-response-hop-limit 2
```

Use it only where instance credentials are unavoidable. An ECS task role or EKS IRSA is preferred, and raising the limit comes with tradeoffs.